**Refused, accepted, or accepted but ineffective: three outcomes for a Claude Tag host entry**

The `allowed_hosts` list of a Bundle credential names the hosts that receive its secret when Claude calls them. In the Claude Tag API, which is in beta and offered only to Claude Enterprise organizations, a successful response doesn't prove that the entry will do what you intend.

Some entries are refused outright. The list can't hold an IP address, a dotless name, `*` by itself, or a host written with a scheme or port. Wildcards that would span unrelated owners, like `*.github.io` or `*.com`, are turned away, as are hosts that no credential can reach, including Anthropic's own. A host or wildcard is also refused when it overlaps a block entry for port 443 in any of your Bundles, even if the overlap concerns just some methods or paths.

Other entries are accepted and take effect, provided that Claude's request uses HTTPS on port 443 and also matches the credential's path prefixes. The method can be anything. An exact name such as `api.example.com` matches nothing else. A wildcard such as `*.example.com` reaches `a.example.com` and `a.b.example.com`, but `example.com` needs an entry of its own.

The third group passes validation and still disappoints. Credentials don't apply to requests that domain entries don't cover; in an environment that Anthropic hosts, requests to GitHub and requests from Claude's fetch tool are among them. Overlap with an allow entry is the other trap. The API lets a credential and an allow entry match the same requests, but the request can then go out without its credential in some channels, so don't add an allow entry for traffic that a credential already covers.